**Q: Searching for credential-level permissions for vaults and finding none. Do vault credentials on Claude Platform on AWS have dedicated IAM actions?**

They have none of their own. Credentials are authorized through the actions of the vault that holds them. Reads fall under `aws-external-anthropic:GetVault`:

```text
GET /v1/vaults/{id}/credentials
GET /v1/vaults/{id}/credentials/{id}
```

Every change to an individual credential, whether creating, updating, archiving or deleting it, falls under `aws-external-anthropic:UpdateVault`:

```text
POST   /v1/vaults/{id}/credentials
POST   /v1/vaults/{id}/credentials/{id}
POST   /v1/vaults/{id}/credentials/{id}/archive
DELETE /v1/vaults/{id}/credentials/{id}
```

Read access does not reveal the secrets. A credential's secret fields are write-only, and `GetVault` never returns them.